**I write the prompts myself, so prompt injection isn't a concern for my computer use agent, is it? I was planning to leave it unattended.**

It is still a concern. Claude's computer use tool can be affected by jailbreaks and prompt injection, like any frontier AI system, and the hostile text doesn't have to come from your prompt. Instructions can be embedded in a webpage or an image that the agent encounters while working. Apply the security precautions that Anthropic describes for the tool.

On leaving it alone: always review and verify the actions and logs carefully. Two kinds of task shouldn't run without human oversight, namely those that demand perfect precision and those that involve sensitive user information.